Beatriz, a product manager, keeps hearing that her team's chat assistant looks frozen. Asked to find all the TODO comments in a codebase, it searches and reads through several steps while the window stays blank.

The Claude Agent SDK has a streaming UI pattern suited to chat interfaces that need to show progress during multi-step agent tasks. Her developers enable partial messages (`include_partial_messages=True` in Python, `includePartialMessages: true` in TypeScript), which delivers raw API events as Claude generates text and tool calls.

The interface writes text chunks as they arrive, shows a status indicator such as `[Using Read...]` when a tool call starts, and prints "done" when that call's block closes. A flag tracks whether a tool call is active so that text streams only outside one. The final `ResultMessage` tells the interface that the agent has finished all work.